**Q: My understanding is that a strong exploratory finding can count as confirmation in a registration trial, and that exploratory work doesn't need to be written into the protocol. Does the template in Anthropic's clinical-trial-protocol skill agree?**

No, it disagrees on both points. Section 9.4.9, Exploratory Analyses, of the NIH/FDA clinical protocol template used by the clinical-trial-protocol skill in the anthropics/healthcare repository reads: "Exploratory analyses cannot be used as confirmatory proof for registration trials. All planned exploratory analyses should be specified in the protocol." An exploratory result is ruled out as confirmatory proof however strong it looks, and any exploratory analysis that you already plan to run should be named in the protocol.